**Decision guide: matching a Zoom Meeting SDK failure to its likely cause**

This guide follows the Meeting SDK Signature Playbook, a reference in the meeting-sdk skill of the partner-built Zoom plugin for Claude, which lives in the anthropics/knowledge-work-plugins repository and supports planning, building and debugging Zoom integrations. By the playbook's account, a "join failed" problem most often comes down to how the signature was generated or to inputs that do not match. Choose the branch that fits the symptom.

**If the failure is "Invalid signature",** check the four common causes the playbook lists:

- The wrong secret was used.
- The `mn` field, which carries the meeting number, has the wrong format.
- The `exp` or `tokenExp` value in the payload has expired.
- The signature was generated for role=1 (start as host) while the user is joining, or the reverse happened.

**If the failure is 4003 Invalid Parameter,** look at whether the flow starts a meeting on the Web, where this error is common. The playbook attributes it to a role mismatch or to missing host requirements. It notes that host start flows often need a ZAK.

**If everything works locally but fails in production,** compare the two environments. The playbook names two common causes: production has different environment variables or a different secret, or the production server has clock skew, meaning its clock is off from the correct time.